A greeting card shop generates verses from a web form, a nightly batch script, and a forgotten admin page. Each was built at a different time, and each has a different model string in its settings. The owner's developer wants a search list before editing anything.

Three strings belong on the list, and all three become `claude-haiku-5-5`, the ID for Claude Haiku 5.5:

| Old value | What it named |
| --- | --- |
| `claude-3-5-haiku-20241022` | Claude Haiku 3.5 |
| `claude-3-5-haiku-latest` | The alias for that Claude Haiku 3.5 ID |
| `claude-3-haiku-20240307` | Claude Haiku 3 |

In a Messages API request body, the field reads:

```json
{ "model": "claude-haiku-5-5" }
```

Both older models are retired on the Claude API. Code on Amazon Bedrock uses that platform's own Claude Haiku 5.5 ID. The rename is one step among several, since the other migration changes, such as removing `temperature`, still apply.